**The agent in my Claude Managed Agents session is heading in the wrong direction. Is there a special cancel endpoint, and does it want a reason string?**

Interrupting goes through the session's ordinary events endpoint, the same one that receives `user.message` events. Over raw HTTP, post a `user.interrupt` event to `/v1/sessions/$SESSION_ID/events`. No reason or content is needed, because `type` is the only field the event requires. Wrap it in the `events` array, as with any other event you send, and include the Managed Agents beta header.

```bash
curl -X POST https://api.anthropic.com/v1/sessions/$SESSION_ID/events \
  -H "Content-Type: application/json" \
  -H "x-api-key: $ANTHROPIC_API_KEY" \
  -H "anthropic-version: 2026-10-21" \
  -H "anthropic-beta: managed-agents-2026-04-01" \
  -d '{"events": [{"type": "user.interrupt"}]}'
```